**After a few weeks of parallel sessions in the Claude Desktop Code tab, my branch list is a mess and I can't tell Claude's branches from mine. Do I have to rename them by hand every time?**

Not for the worktree branches Desktop creates once you set a **Branch prefix**. The setting is in **Settings > Code** or **Settings > Claude Code**, and Claude Desktop prepends its value to every worktree branch name. A shared prefix keeps the Claude-created branches organized and easy to recognize in a list.

The prefix concerns worktree branches, meaning the branches of sessions you start with **Worktree** turned on, where each session runs in its own isolated Git copy of the project.